## Catching redirects and page-started navigations

A redirect, a subresource load or a navigation triggered by the page itself bypasses the SDK's address check in the Anthropic TypeScript SDK's beta browser toolset (`browser_toolset_20260801`), which covers only what the model requests. Closing the gap is the driver's job: intercept requests, run the same check, and abort whenever it throws anything. When the blocked request is a navigation the page started, add `{ type: 'navigation_refused' }` to the reported state changes. The check is the `urlPolicy` option. Since the toolset gives no access to it, save your own reference, and always await it, or an async policy blocks nothing.

```ts
this.policy = options.urlPolicy; // save it in the constructor

try {
  await this.policy?.({}, url); // inside the request handler
} catch {
  // abort the request here
}
```